**Q: New admin here. What counts as a "managed profile" for Claude Desktop, and does it win over the Enterprise Admin Console?**

A managed profile takes one of three forms, depending on the operating system:

- macOS: a configuration profile
- Windows: a registry policy
- Linux: the `/etc/claude-desktop/managed-settings.json` file

Which configuration the device uses depends on the keys in the profile. If the profile sets any key other than app-behavior keys, the device uses the profile's configuration until its user moves the device to the admin console. Moving requires Claude Desktop 2.37337.0 or later. As an admin, you can prevent that move, or allow it only for your own organization.